Marta runs finance operations for a design agency. Colleagues who want more room to spend have been messaging her directly, and she copies each message into a spreadsheet so that she can see who asked last. The spreadsheet is always a little out of date.

The Claude API can give her that list directly. Its List Spend Limit Increase Requests endpoint is called with the HTTP method `GET` on the path `/v1/organizations/spend_limit_increase_requests`, and it returns spend limit increase requests ordered with the most recent first. The newest request sits at the top of the `data` array, so Marta's script needs no sorting step to show what came in last.

```bash
curl https://api.anthropic.com/v1/organizations/spend_limit_increase_requests \
    -H 'anthropic-version: 2026-10-21' \
    -H "Authorization: Bearer $ANTHROPIC_API_KEY"
```

Requests from people who are no longer members are left out of the list.